**So every tool in the Cloze MCP Server is either a person tool or a project tool, correct?**

No. Six of the Cloze MCP Server's 20 tools fall outside those two groups: `about_me`, `add_note`, `add_todo`, `full_content`, `save_draft` and `timeline`. None of these names begins with `person_` or `project_`. The other 14 tools split evenly, with seven person tools such as `person_find` and seven project tools such as `project_find`. The Cloze MCP listing in the Claude Marketplace, which covers Cloze Relationship Management, shows all 20 in one alphabetical list that opens with `about_me` and closes with `timeline`.